# Worked Example: A Spreadsheet and a Slide Deck from One Claude Request

An analyst wants an Excel workbook of quarterly figures and a PowerPoint summary. Claude Skills, packages of instructions, code and resources that Claude loads on demand, fit this job. The Claude Cookbook tutorial "Introduction to Claude Skills" (October 14, 2025) teaches this kind of Excel, PowerPoint and PDF generation, and the same Skills power file creation and editing in Claude.ai.

**Picking Skills.** Both formats are covered by Anthropic-managed Skills, the pre-built set that Anthropic maintains: `xlsx` and `pptx` here, with `pdf` and `docx` also available.

**Combining them.** Skills compose, so one request can carry both. Using the tutorial's beta API in Python, with `client` an `Anthropic` client:

```python
response = client.beta.messages.create(
    model="claude-sonnet-4-6",
    max_tokens=4096,
    container={"skills": [
        {"type": "anthropic", "skill_id": "xlsx", "version": "latest"},
        {"type": "anthropic", "skill_id": "pptx", "version": "latest"},
    ]},
    tools=[{"type": "code_execution_20250825", "name": "code_execution"}],
    messages=[{"role": "user", "content": "Create an Excel file and a PowerPoint summary..."}],
    betas=["code-execution-2025-08-25", "files-api-2025-04-14", "skills-2025-10-02"],
)
```

**Token cost.** Listing two Skills is cheap at the outset. Claude starts with only the YAML frontmatter metadata from each Skill's SKILL.md and pulls in the full contents when that Skill is relevant.

**Reliability.** Skills ship with tested helper scripts, which Claude can run right away instead of writing code from scratch. That saves time, cuts errors and makes results more consistent.